**Are MCP Inspector flags global across web, CLI and TUI?**

*It's one binary, so I took it for granted that I could change `--cli` to `--tui` and leave the rest of my command line alone. Is that safe?*

Not always. The `mcp-inspector` binary is only a launcher, and it owns just the mode flag and `-h`/`--help`. Options like `--catalog`, `--config`, `--server-url`, `--transport`, `--method` and the OAuth flags belong to whichever client you selected. The MCP Inspector's Web, CLI and TUI clients do not all define an identical set, so a flag that is valid in one mode may not exist in another. Check the flags for the specific client before switching; `mcp-inspector --cli --help` prints the CLI's.